**Q: I've been logging auto mode denials in Claude Code, and the `reason` values look inconsistent. Some are bracketed, some are sentences. How do I read them?**

The `reason` field of a `PermissionDenied` hook reflects how the denial came about, and three cases account for what you see:

* **The classifier gave a verdict.** In most sessions the text is the matched policy or rule in square brackets, for example `[Destructive or Unwanted Actions]` or `[Irreversible Local Destruction]`. Other forms exist, so don't assume brackets.
* **The classifier gave no verdict.** The text begins with `Auto mode could not evaluate this action and is blocking it for safety`.
* **The classifier model was unavailable, or a server check failed or timed out.** The text is `Classifier unavailable`.